To find out which contracts in a set contain an evergreen renewal clause, a Claude Code user can type `/contracts which of these have an evergreen renewal clause?`. Two preparations come first: the contracts (.pdf, .docx, .xlsx, .pptx, .txt, .md or .html) are copied into a folder such as `corpora/mycontracts` inside a project directory, and Claude Code is launched from that project directory. The files are read in the first time the command is used. The command invokes Contract Reasoning, a skill in Anthropic's Claude for Healthcare plugin.